**Observable protocol behavior (MCP, SEP-2484)**

Observable protocol behavior, as defined in SEP-2484 (created 2026-03-27), is Model Context Protocol (MCP) behavior that a conformant peer can detect in one of three ways:

- by inspecting messages on the wire;
- through transport-observable side effects: HTTP status codes, headers, connection lifecycle and OAuth redirects;
- through process-observable side effects for local transports: stdio stream content and exit codes.

Standards Track proposals that introduce or modify such behavior need conformance tests to reach `Final`.